# How to Find Out What Claude Can Visualize from a Dataset

This procedure comes from lesson 33 of the Claude Academy course AI Fluency for Scientists (beta), a 5-minute lesson titled "Push the visualization capabilities: ask what it can show you." The lesson points out that AI can produce visuals a scientist might lack the time or skills to make, including detailed 3D renderings, animations and interactive figures. Every prompt goes into the same Claude chat.

1. Download one of the lesson's three open datasets. One option is the NASA Exoplanet Archive spreadsheet of every confirmed planet outside our solar system, covering size, mass, orbit and distance. Caltech operates the archive, and you should credit it if you publish from the data.

2. Attach the file and send: "Tell me in two lines what is in this file."

3. Ask for ideas: "What could you show me from this data that I might not know you can make? Give me three ideas, including 3D, animated or interactive figures. For each one, say what I would see that I can't see now."

4. Choose the idea that interests you most and send "Build idea number [n]", with its number filled in.

5. Check the figure against the file and ask Claude to fix any faults.

6. Ask for more interactivity. Request the ability to choose what is shown and what is compared, to step or play through the data, and to click any point to see the values behind it. Then ask for one question about the data that only playing with the figure could answer.

Step 3 carries the lesson's key takeaway: you can't ask for what you don't know is possible, so ask an AI what it could make before telling it what to make.